**Q: Any way to stop a 5-minute Claude API prompt cache entry from expiring without getting back a reply I'd only throw away?**

Send a request with `max_tokens: 0` before the entry expires. Anthropic measured this on October 20, 2026, on Claude Fable 5.1, Claude Opus 5.5, Claude Sonnet 5.5, and Claude Haiku 5.5, three times per model, using a 10,000-token system prompt.

The `max_tokens: 0` request went out 4 minutes after the cache write. It returned no output, read the whole entry, and wrote nothing to the cache. Another request 4 minutes later, 8 minutes after the write, still read the whole entry. When the refresh was skipped, that 8-minute request read nothing and had to write the prefix again.